One shared helper builds every reply that a public library's app sends when its agent calls the library's place-a-hold function. The helper writes the call's ID under the same key each time, which is wrong for one of the two reply types.

Claude Managed Agents (beta) names a custom tool call differently in each. The approval decision, `user.tool_confirmation`, uses `tool_use_id`. The tool's output, `user.custom_tool_result`, uses `custom_tool_use_id` and carries `content`. Both take the `id` of the `agent.custom_tool_use` event. The server can also refuse a late result, so catch that in Python:

```python
try:
    client.beta.sessions.events.send(
        session_id,
        events=[
            {
                "type": "user.custom_tool_result",
                "custom_tool_use_id": event.id,
                "content": [{"type": "text", "text": result}],
            },
        ],
    )
except anthropic.BadRequestError as error:
    print(f"Answer to {event.name} refused: {error.message}")
```